Production has wrapped on a documentary, and the film company wants its editing-notes agent off the footage-library tool. The current agent version lists one helper, but a version from the spring listed two others.

All three helpers count. In self-hosted Claude Managed Agents, stopping access under a workload authorization grant (the beta mechanism that gets each agent its own OAuth token for an MCP server) covers each subagent that any version of the agent lists.

First, the developer removes the MCP server's entries and toolsets from the agent and from those subagents. New calls under the grant then fail, although a call that is already running can still finish. Second, the authorization server is told to refuse the agent and the same subagents and to revoke their tokens. A server restart and the revocation of other vault credentials for that MCP server follow. The `wag` credential and its vault remain untouched.